Mei maintains internal tools and is about to hand her Claude Code plugin to colleagues. Her automation points at scripts using a path typed out for her own laptop, and her script folder has become a pile.

The made-up `enterprise-devops` plugin, the advanced example in the plugin-structure skill of Anthropic's plugin-dev plugin (claude-plugins-official repository), handles both problems. Its command hooks, the hooks that run a shell script, start every script path with `${CLAUDE_PLUGIN_ROOT}`, which the skill presents as the portable way to reference paths in a plugin:

```json
"command": "bash ${CLAUDE_PLUGIN_ROOT}/hooks/scripts/security/scan-secrets.sh"
```

The scripts sit under `hooks/scripts/` in three subdirectories by purpose. `security/` holds `scan-secrets.sh`, `validate-permissions.sh` and `audit-changes.sh`; `quality/` holds `check-config.sh` and `verify-tests.sh`; `workflow/` holds `notify-team.sh` and `update-status.sh`. Mei can copy the path prefix and the folder split together.